Ravi's report for a property-management team always shows exactly 20 saved memories, although the agent has clearly stored more. His script makes one request and stops.

The List Memories endpoint in the Claude API beta for Amazon Bedrock is paginated, so a single response is one page of results. The first request omits the `page` query parameter. Each response includes `next_page`, and passing that value as `page` fetches the following page:

```
GET /anthropic/v1/memory_stores/{memory_store_id}/memories
GET /anthropic/v1/memory_stores/{memory_store_id}/memories?page={next_page}
```

An example `next_page` value is `page_MjAyNS0wNS0xNFQwMDowMDowMFo=`. Ravi wraps the call in a loop that repeats while `next_page` holds a string and ends once it is `null`, which signals that no more results remain.